`pause_turn` as a `stop_reason` can arrive while a call to the Claude API's advisor tool (beta) is pending: the response has the advisor's `server_tool_use` block and no `advisor_tool_result`. Append the assistant message unchanged and resend with the same advisor tool and beta header. No user message or `tool_result` is needed. The API runs the pending call and continues the turn, which can pause again, so this Python code loops.

```python
while response.stop_reason == "pause_turn":
    messages.append({"role": "assistant", "content": response.content})
    response = client.beta.messages.create(
        model="claude-sonnet-5",
        max_tokens=16000,
        betas=["advisor-tool-2026-03-01"],
        tools=tools,  # same advisor tool
        messages=messages,
    )
```

Requests that enable Resumable Messages (beta) continue with the resumption token instead.